**Smallest settings template in plugin-dev's plugin-settings examples?**

That is the basic configuration template, saved as `.claude/my-plugin.local.md`. Its YAML frontmatter (the settings block between the `---` lines) contains only two keys, `enabled: true` and `mode: standard`. A short markdown description follows:

```markdown
---
enabled: true
mode: standard
---

# My Plugin Configuration

Plugin is active in standard mode.
```

It is the first of four templates for Claude Code plugin settings in the skill's `example-settings.md`, in the anthropics/claude-plugins-official repository. The other three cover advanced configuration, an agent state file and a feature flag pattern.